**Roles in Claude Team and Enterprise plans**

A role in a Claude Team or Enterprise plan account dictates what an individual can see and do there. Four roles are built in: User, Admin, Owner and Primary Owner. Each one is provisioned with its own set of permissions, which cover billing, chat controls, features and integrations, membership management, security and data controls, and usage analytics. Enterprise plans additionally support custom roles.